**Q: Is there a way to get one overview of the economy and rates markets from the LSEG plugin, instead of pulling each number myself?**

The `/macro-rates` command in the LSEG Financial Analytics Plugin does this. It builds a macro and rates dashboard that contains economic indicators, yield curves and swap spreads. The domain knowledge comes from the plugin's `macro-rates-monitor` skill, which covers macro indicators, yield curve shapes, real rates and financial conditions. The plugin is partner-built, sits in Anthropic's anthropics/financial-services repository, and uses LSEG financial data and analytics.